`Claude stopped early:` begins the line that Anthropic's Python async tool loop tutorial program prints when a Claude Messages API response has a stop reason other than `tool_use` or `end_turn`. If the line ends in `max_tokens`, raise `max_tokens` in the loop's request, where it is 1024, and run the program again. A 400 error on exit is a different problem: look up its message in the list of async tool errors.

```python
if response.stop_reason not in ("tool_use", "end_turn"):
    print(f"Claude stopped early: {response.stop_reason}")
    return
```